**Where's the amount the employee asked for? I want to approve exactly that, and our own tool already tells them the outcome.**

There isn't one: a Claude Enterprise spend limit increase request carries no requested amount. You supply the new limit when approving, in the required `amount` field, a non-negative integer decimal string in minor units. `period` is optional and defaults to `"monthly"`. Set `suppress_notification` to `true` (default `false`) so Anthropic doesn't email the member about the approval.

```bash
curl -X POST "https://api.anthropic.com/v1/organizations/spend_limit_increase_requests/slir_01AbCdEfGhIjKlMnOpQrSt/approve" \
  -H "x-api-key: $ANTHROPIC_ADMIN_KEY" \
  -H "content-type: application/json" \
  -d '{"amount": "75000", "suppress_notification": true}'
```

The Claude Enterprise Admin API is in public beta for Enterprise organizations with usage credits enabled.